**How does a self-hosted Claude Managed Agents server know which of our services are allowed to receive an agent token?**

You list them in `agent_identity.direct.audiences`. Each entry describes one receiver with two fields: `audience`, a URL, and `urls`, the URL prefixes of that receiver's MCP servers.

```yaml
agent_identity:
  direct:
    audiences:
      - audience: https://tickets.example.com
        urls:
          - https://tickets.example.com/mcp
```

The setting has no default and no environment variable, so it goes in the settings file: `compose.config.yaml` on Docker Compose, or the Helm chart's `server.config` value on Kubernetes. Like any `agent_identity.*` setting, it turns on agent identity, which also requires `agent_identity.issuer` and exactly one signing key location.